A student building her first Zoom backend has all the pieces written but is unsure in what sequence her startup file should run them.

The Rivet SDK runbook in the partner-built Zoom plugin, kept in Anthropic's `anthropics/knowledge-work-plugins` repository, gives a lifecycle order for a `@zoom/rivet` app:

1. Instantiate the module client or clients with their auth and receiver options.
2. Register webhook listeners before traffic arrives.
3. Start the client servers and note each module's port.
4. Expose `/zoom/events` for each active receiver endpoint.
5. Make API calls through `client.endpoints.*`.

Listener registration thus comes before the servers start and before the endpoint is exposed. Noting ports in step 3 is useful later, since the same runbook traces failing events to a wrong URL, port or path, and multi-module collisions to duplicate ports.